**Timeline: how in-line visuals reached Claude's conversations**

Anthropic's feature for interactive charts, diagrams and visualizations in the Claude apps arrived in stages. "In-line" means that the visual appears within Claude's response itself.

**Fall 2025.** Anthropic previewed Imagine with Claude, which it described as a new way for Claude to build visuals in real time, without any code. The later chat feature is a version of this preview.

**Earlier in 2026.** Claude began using purpose-designed formats for certain topics. Recipes, for instance, started to appear with their ingredients and steps, and a question about the weather began to return a visual. Anthropic counts these formats, together with the in-line visuals, as part of a broader set of improvements to Claude's responses. In describing those improvements, the company also noted that users can interact directly with apps like Figma, Canva and Slack within their discussions.

**March 12, 2026.** Anthropic announced that Claude could create interactive charts, diagrams and other visualizations in-line in its responses. The feature came to Claude's chat conversations as a beta. At launch, Anthropic said it was available on all plan types.

**April 22, 2026.** An update to the announcement reported that the feature was now also available in Claude Cowork, on all paid plans.

The two availability statements cover different scopes. The March statement concerned chat conversations and every plan type, while the April statement concerned Claude Cowork and paid plans.